A nightly job rewrites event listings for a city-guide website, using a component that cannot sign AWS requests. The developer wants the job to obtain its own fresh key at start-up, with nobody clicking through a web page first.

Claude in Amazon Bedrock (`bedrock-mantle`) accepts bearer tokens, called Amazon Bedrock API keys by AWS, in short-term and long-term types. Either type can be generated in the Amazon Bedrock console. A short-term token has a second route: one of AWS's token generator libraries. That route suits the job.

The resulting short-term token lasts up to 12 hours or until the AWS session that generated it ends, whichever comes first, and it works only in the region where it was generated. Instructions are in the Amazon Bedrock User Guide at `https://docs.aws.amazon.com/bedrock/latest/userguide/api-keys.html`.